# Worked example: preparing a Claude Code plugin release

Priya maintains a Claude Code plugin and the `marketplace.json` file that lists it. She also writes skills for her team. Here is how four changes from April 2026 shape her release day.

**She adds a theme.** Claude Code 2.1.118 (April 23, 2026) introduced named custom themes. Users could create them and switch between them from `/theme`, or edit the JSON files in `~/.claude/themes/` by hand. Plugins gained the ability to ship themes too, through a `themes/` directory, so Priya creates that directory in her plugin.

**She updates a skill.** One of her skills needs to mention the effort level in use. Since 2.1.120 (April 28, 2026), a skill's content can refer to the current effort level with a placeholder:

```markdown
The current effort level is ${CLAUDE_EFFORT}.
```

**She validates her files.** Priya's `marketplace.json` carries `$schema`, `version` and `description` at its top level, and her `plugin.json` carries `$schema`. Version 2.1.120 changed the validator to accept all three keys at the top level of `marketplace.json` and `$schema` in `plugin.json`, so she checks that she is on that version or later and runs:

```bash
claude --version
claude plugin validate
```

**She tags the release.** The last step uses a command that arrived in 2.1.118. It creates release git tags for plugins and performs version validation:

```bash
claude plugin tag
```

Two version thresholds apply to this workflow. Themes and `claude plugin tag` need 2.1.118, while `${CLAUDE_EFFORT}` and the extra accepted keys in `claude plugin validate` need 2.1.120.